Given a provider's 10-digit NPI number, the NPI MCP connector can return the demographics, addresses, specialties and identifiers for that one provider. The Healthcare MCP Tool Reference included with Anthropic's Prior Authorization Review Skill, a Claude Code skill for payer review of prior authorization requests, names the tool for this lookup `npi_lookup_provider`.